A backend engineer is sketching her own coding agent and wonders what has to happen inside a fresh container before the model writes its first line. She studies riv2025-long-horizon-coding-agent-demo, Anthropic's archived re:Invent 2025 repository, for one worked answer.

Two Python files split the job. `bedrock_entrypoint.py`, the orchestrator, initializes the container. It fetches the GitHub token from AWS Secrets Manager, clones the harness repo (the codebase that runs the agent), sets up SSH and installs a post-commit git hook.

`claude_code.py` then runs the agent loop. It loads `BUILD_PLAN.md`, the specification of the app to build, together with the system prompts. It sends the initial message to Claude via the Claude Agent SDK and runs an async loop that processes tool calls. The repository is offered as-is for reference, so she treats it as a starting point.